A startup founder is building a tutoring app on the Zoom Video SDK and wants students to split into study groups mid-lesson. She searches for a ready-made call that divides a session into smaller rooms and finds nothing.

According to the Zoom plugin's breakout-rooms reference (anthropics/knowledge-work-plugins), the Zoom Video SDK does not have native breakout rooms. It uses a concept called "Subsessions" instead, which requires manual session management.

The reference lays out three steps. The developer creates separate Video SDK sessions, moves participants between those sessions programmatically, and implements their own room management logic. For the tutoring app, each study group would be its own Video SDK session, with the app's code handling who goes where. The reference links to a Zoom blog post on the approach: https://developers.zoom.us/blog/build-breakout-rooms-for-video-sdk/